An application on Claude Platform can meet a refusal category in three places and read one vocabulary in all of them. A Managed Agents idle event carries it in `stop_details.category`, a `fallback` block carries it in `trigger.category`, and the API reference lists the values under `refusal_stop_details.category` on `messages`. Code that interprets any of these fields should allow for unfamiliar values, because new categories can be added over time.